# Stripping thinking blocks from a stored history in Python

Suppose you delete injected text from a saved Claude API conversation. The deletion edits the history, so later `thinking` blocks fail the prefix check (the test that the conversation before a replayed block is unchanged) and the API can return a 400.

The beta setting `prefix_mismatch_behavior: "drop_block"` is the wrong tool here, because it leaves that thinking in the stored history. Strip blocks by hand after removing a secret, personal data or injected text, and also where the setting cannot be sent or thinking is off.

The rule has two branches:

- Normally, remove the block the error names and every later `thinking` and `redacted_thinking` block.
- If the history holds `role: "system"` messages, or two messages of the same role in a row, remove every such block.

```python
THINKING = {"thinking", "redacted_thinking"}

def strip_thinking(messages, first_bad):
    """first_bad: (message index, block index) of the block the error names."""
    roles = [m["role"] for m in messages]
    strip_all = "system" in roles or any(
        a == b for a, b in zip(roles, roles[1:])
    )
    start = (0, 0) if strip_all else first_bad
    for i, m in enumerate(messages):
        if isinstance(m["content"], list):
            m["content"] = [
                b for j, b in enumerate(m["content"])
                if not (b["type"] in THINKING and (i, j) >= start)
            ]
    return messages
```

Save the result and leave the removed blocks out from then on.

The same repair works for a saved session that fails on every request, which means the edit is stored in it; sending `"drop_block"` for the whole session is the other remedy where it applies. New thinking remains valid provided nothing before it changes again. When the edit was not deliberate, find its cause so that fresh sessions avoid it.